Operations staff at one wealth management AI company now reach the same Claude APIs as its developers, by way of quasi-no-code tools such as n8n. Inside that company, Claude models also handle preparation for customer calls, drafting of product specs, internal meeting intelligence and RAG-based search over documentation and customer call notes. Quick code generation, refactoring and the first pass on pull request reviews go to Claude Code. The company is Nevis, which Anthropic's case study describes as AI-first internally.